**Finding the values for a GPU Job's nodeSelector and tolerations**

A Kubernetes Job's `nodeSelector` and `tolerations` are taken from the labels and taints that the GPU pool's nodes carry, and those differ between clouds and between sites. When the user's role is allowed to read nodes, one command displays them:

```bash
kubectl --context <ctx> get nodes --show-labels
```

Without that permission, the user asks for the values. The resource name advertised by the device plugin is required too, and it is `nvidia.com/gpu` unless the platform team states another. Binder Gauntlet (anthropics/life-sciences) lists all of these as cluster-side needs for Route B.